**Q: I trade currencies and stocks. TextToQuant is a crypto-only backtester, isn't it? And does it give more than a final number?**

It isn't limited to crypto. The TextToQuant plugin's listing in the Claude marketplace says you can run and rerun backtests from Claude across crypto, forex and equities. A backtest here is a test of your plain English strategy on real market data.

The output is also more than one figure. A full report contains a price chart with trade markers, equity and drawdown, a trade ledger, Monte Carlo and the metrics board.